Extra keys have to be stripped from training examples before they go into a dataset for finetuning Claude on Amazon Bedrock, because nothing outside the defined structure is permitted. That structure consists of the `messages` list and one part you may skip: an example with no system message is acceptable. The skippable part is the `system` field. Both rules, the ban on extraneous keys and the optional status of `system`, are listed in the Claude Cookbook tutorial for Claude 3 Haiku finetuning from August 2024.